Not every Zoom Contact Center service on Android is identified the same way at initialization. Among the Kotlin samples in the partner-built Zoom plugin (GitHub repository anthropics/knowledge-work-plugins), the scheduled callback service is given an API key through `apiKey = callbackApiKey`. The chat and video services are each given an entry identifier instead, and the `ZoomCCItem` field that holds it is `entryId`. A chat item therefore reads:

```kotlin
ZoomCCItem(
    entryId = chatEntryId,
    sdkType = ZoomCCIInterfaceType.CHAT,
    serverType = CCServerType.CCServerWWW
)
```

The video item uses `entryId = videoEntryId` in the same position.